**Docfarm only works on new content made in Claude, right? I've got a folder of old PowerPoint decks and PDFs that I assume it can't touch.**

That assumption is mistaken. Docfarm, a plugin in the Claude marketplace, says in its listing that it rebuilds static PowerPoint (PPTX) and PDF files into interactive web pages. The rebuilt versions are delivered as multi-device links, and the listing says the upgrade happens right inside the chat with Claude. An existing deck or PDF is therefore a valid starting point, alongside pages, slides and dashboards made from scratch.